**Our service sends `speed: "fast"` to Claude Opus 4.6 with the beta header and never gets errors, so we're on fast mode, right?**

No. Claude Opus 4.6 has no fast mode support. When a `speed: "fast"` request to that model includes the `fast-mode-2026-02-01` beta header, it succeeds instead of failing, but it runs at standard speed. Look at `usage.speed` in one of your responses and you will see `"standard"`.

That lenient handling doesn't hold everywhere. On Claude Models on Google Cloud (Anthropic managed), the same Claude Opus 4.6 request is rejected with a `400` error, header or not. To get the faster output, move to a model that supports fast mode on your platform, for example Claude Opus 5.5 on the Claude API.